Looking up one's own organization in the Claude API does not require knowing the organization's ID beforehand. The API key that authenticates the request determines which organization is returned, and the URL carries the fixed word `me` instead of an identifier. That design belongs to Get Current Organization, the beta endpoint reached at:

```
GET /v1/organizations/me
```